From his desk at a bicycle-courier cooperative, a developer can reach the mail relay by typing just `relay`. He puts that one word in the alert configuration for the delivery-dispute agents, which run with Docker Compose.

A Docker Compose deployment of self-hosted Claude Managed Agents needs the complete hostname of the SMTP server in `mail.host`, domain included and with no port. The SMTP server's certificate must match that value too.

```yaml
mail:
  host: relay.example.com
  from: cma-server@example.com
  recipients:
    - alerts@example.com
```

After editing the settings file, he recreates the container and sends a test message:

```bash
docker compose up -d --force-recreate cma-server
docker compose exec cma-server /opt/cma-server/bin/linux_amd64/cma-server check-mail \
  -config /etc/cma-server/config.yaml -to user@example.com
```

He replaces `user@example.com` with a recipient's address, and on an Arm host he uses `linux_arm64` in place of `linux_amd64`.